**Q: I'm new to product counsel work and trying out Anthropic's product-legal plugin. What happens when one issue in a launch review is too big to fit in the memo?**

The launch-review skill tells Claude to spawn a deeper assessment through another skill in the plugin, feature-risk-assessment. The trigger is a finding that is complex enough to need its own document. Two examples are given in the skill's instructions: a novel AI feature and a children's product. The launch review itself walks each category of your team's review framework and produces one memo, and this handoff covers the finding that needs more depth. Both skills are part of the product-legal plugin in the claude-for-legal GitHub repository, whose README lists feature risk assessment among product counsel's primary workflows.